**Stopping in-flight Claude calls on server shutdown**

*When my Node process is told to exit, how do I stop pending requests? Some stream, some don't. Anthropic TypeScript SDK.*

There are two mechanisms. A request accepts an `AbortSignal` through the `signal` request option, and a stream returned by `client.messages.stream()` has an `abort()` method you can call directly.

```typescript
const controller = new AbortController();

const pending = client.messages.create(
  {
    max_tokens: 1024,
    messages: [{ role: "user", content: "Write a short story" }],
    model: "claude-opus-5-6"
  },
  { signal: controller.signal }
);

// In the shutdown handler:
controller.abort();
```

Whichever route you take, the SDK throws `APIUserAbortError`, so keep a `catch` around the code that awaits the result. A check for `Anthropic.APIError` matches this error too.